`zoomCampaignSdk:ready` is the gate for calls to the Zoom Contact Center campaign SDK, according to the contact-center/web skill of the partner-built Zoom plugin in Anthropic's knowledge-work-plugins repository. The skill states the rule as one of its hard guardrails: "For campaign SDK, gate calls behind `zoomCampaignSdk:ready`." The campaign SDK is what the skill's `zoomCampaignSdk` pattern uses for external website embeds.